**Fields of event data objects in Claude API beta webhooks**

The event data objects for agent, deployment, deployment run, environment and session events in the Claude API beta webhooks share one small shape. Each has `type` (the event name), the ID of the resource that triggered the event, `organization_id`, `workspace_id` and the deprecated `id`. The IDs are strings, and the objects define no other fields of the resource. Session thread events add one more ID, `session_thread_id`.

```json
{
  "type": "environment.updated",
  "environment_id": "<environment id>",
  "organization_id": "<organization id>",
  "workspace_id": "<workspace id>",
  "id": "<deprecated resource id>"
}
```